`allowed_hosts`, found in `auth.environment_variable.networking.limited` of the `anthropic_beta_vault_credential` resource in the Anthropic Terraform provider, lists the destination hosts of the outbound requests that the credential's secret is substituted into. The list can have up to 16 entries. Each entry is a bare hostname (`api.example.com`), an IPv4 address (`192.0.2.1`) or a `*.` wildcard (`*.example.com`). URLs, ports, paths and IPv6 addresses aren't accepted.

```terraform
limited = {
  allowed_hosts = ["api.example.com", "192.0.2.1", "*.example.com"]
}
```